Coloring a full comic issue is a slow job, and the developer of a comic-art app expects some special signal when Claude decides to pause for it. She looks for a new stop reason and finds none.

With async tools on the Claude Messages API, a call to the wait tool (declared in `tools` with `type` `wait_20261101` and `name` `wait`) arrives like any call to a tool that the application runs. The response has a `stop_reason` of `tool_use` and a `tool_use` block:

```json
{ "type": "tool_use", "id": "toolu_02", "name": "wait", "input": { "timeout_seconds": 120 } }
```

Her tool loop can branch on the name `wait`. The `timeout_seconds` input is optional: `claude-opus-5-6` sets it to limit this one wait, so the handler must also cope with calls that omit it. The API doesn't act on the value. The application does the waiting, applies the limit, and answers the call.